When an auditor adds up the detail lines in an events agency's Claude Enterprise export, busy days look thin: no day ever has more than 100 lines, however finely the report is grouped.

The export uses the legacy `usage_report` and `cost_report`. They return time buckets, oldest first and including empty ones, and each bucket holds at most its top 100 groups. Their `limit` counts buckets.

The Usage and Cost Analytics API (beta, header `anthropic-beta: analytics-usage-cost-2026-08-24`) has no such cap. `/analytics/usage` and `/analytics/cost` return a row for every combination with data, and `limit` counts those rows. The `order_by` parameter ranks rows by a chosen metric across the whole range, or orders them by time bucket. For a chronological audit file, the developer requests:

```
time_bucket_width=1d&order_by=time&order=asc&limit=1000
```

Days without data produce no row, unlike the legacy empty buckets.